**Q: "Workflow" in Claude API apps: what does it actually mean?**

It means a series of calls to Claude, meant to solve one specific problem through a predetermined series of steps. You, the developer, settle on the sequence in advance and write it out in code. For example, an app that turns a picture of a metal part into a 3D model might first ask Claude to describe the object, then ask it to model the object, then render the model, and finally ask Claude to grade the rendering. The contrast is with an agent, where Claude receives a goal and tools and figures out the steps on its own.